# Design note: running your own proxy in front of Amazon Bedrock

Some Claude Desktop on 3P deployments send requests to Amazon Bedrock through a proxy set with a base URL key. Safety reviews travel in those requests, so the proxy's behavior affects whether sessions work.

**Requirement: forward requests unchanged.** From Claude Desktop 19.39161.1, a session in the Claude tab in **Manual** mode asks the inference provider to review Claude's shell commands and the sub-agents that Claude starts. If the proxy refuses requests that ask for this review, turns in the Claude tab can fail. Disabling Auto mode is no workaround, because the Manual mode review happens even where `autoModeEnabled` is `false`, and no Claude Desktop setting turns it off. The proxy should pass each request through without altering it.

**Verification for Auto mode.** In Auto mode, sessions ask the provider to review Claude's actions. Claude Code's built-in check, which covers a missing review, ends on February 16, 2027. Before that date, follow "Test Auto mode checks on one device" for each model that users can select, starting at **Start a Code session in Auto mode**. Success means the diagnostic report shows a `verdict` line and doesn't show a `no_verdict` line.

Two adjustments apply when an Amazon Bedrock deployment runs that test:

- The procedure's results table sometimes says to check a gateway. Read that as the proxy you configured with the base URL key.
- Instructions about the **Server-side Auto mode checks** setting can be skipped, since the setting has no effect with this provider.